A dual-era implementation in the Model Context Protocol (MCP) supports both modern and legacy protocol versions, and revision `2026-07-28` permits servers to be built this way. A server MAY implement both behaviors if it wishes to serve legacy clients, which expect an `initialize` handshake (`2025-11-25` and earlier), along with modern clients, which use per-request metadata (`2026-07-28` and later). Doing so is optional.